**`tool_search`, `advisor` and `context_management` compaction**

The tool search tool (`tool_search`) is a server-side tool run by Anthropic that searches the request's tool definitions in memory per call. The advisor tool (`advisor`) returns the advisor model's output in the API response, with nothing stored server-side afterward. Threshold compaction (`context_management`) round-trips its results statelessly through the API response. In the Claude Messages API, all three are eligible for zero data retention (Legacy ZDR and the beta Enterprise Frontier Safeguards ZDR), and none is HIPAA eligible.